**Q: If a TRES contact already has tags and my import file lists a different one, the new tag just gets added to the list, doesn't it?**

It doesn't. The TRES GraphQL mutation that sets tags, `setCustomAccountNameLabelTags`, is a replace operation, not an append. A contact currently tagged `["Exchange", "Custodian"]` that is imported with `["Vendor"]` has its old tags overwritten. The tres-import-contacts skill in the TRES Finance plugin for Claude Code calls it like this:

```graphql
mutation SetContactTags($identifier: String!, $tags: [String]!) {
  setCustomAccountNameLabelTags(identifier: $identifier, tags: $tags) {
    accountTxsSummary {
      accountIdentifier
      displayName
    }
  }
}
```

The skill tells Claude to warn you about the overwrite for any contacts being updated that already have tags. That warning belongs to the existing-contacts check, which runs only for imports of 50 or more rows.